An IT help-desk vendor already tags its chat requests by client company and is about to add long-running troubleshooting jobs on Claude Managed Agents. The plan assumes that the same tag will carry over.

The tag is a user profile ID, a `uprof_` value sent in the `anthropic-user-profile-id` header so that Anthropic can tell each end customer's traffic apart and apply a safety restriction or ban to one user profile. Claude Managed Agents sessions ignore that header. Their usage isn't attributed to any end customer, regardless of the ID sent.

A vendor that uses Claude Managed Agents to serve end customers should contact its Anthropic account team. The chat side needs no change: on the Claude API, the header attributes Messages, token counting, Message Batches, and OpenAI SDK compatibility requests.